A key that has no organization of its own has nothing to fall back on in the Claude Enterprise Plugins API, so each of its reads must name a target. Other keys default to the organization they were created in, and a `read:org_audit` or `read:compliance_org_data` key created for all linked organizations can name a linked one. The target is the UUID from claude.ai's settings or its `org_`-prefixed form:

```
GET /v1/organizations/plugin_marketplaces?organization_id={organization_id}
```

This query parameter, `organization_id`, works on every `GET` endpoint and on no write.